# Onboarding memo: taking over the browser agent

Welcome to the team. Our agent pairs `claude-opus-5-6` with the Python SDK's browser toolset, which is in beta. We wrote the driver, `MyBrowser`, as a subclass of `BetaAbstractBrowserToolset20260801` around our browser controller, `backend`.

Treat every page as untrusted input. What the model does next follows from what it reads, so page content or injected text can attempt to exfiltrate host files, probe internal services, or trigger actions that have real consequences.

So far we run only against a throwaway browser, with this minimal gate:

```python
from anthropic.tools import ToolError
from anthropic.tools.browser import BetaURLContext


def is_allowed(url: str) -> bool:
    return url.lower() == "about:blank"


def url_policy(context: BetaURLContext, url: str) -> None:
    if not is_allowed(url):
        raise ToolError(f"blocked: {url} is not on an allowed host")


browser = MyBrowser(backend, url_policy=url_policy)
```

A URL passes when the function returns nothing. If it raises `ToolError`, the SDK doesn't run `navigate`, and the message goes back to Claude.

Moving beyond the throwaway browser takes six steps:

1. Write a URL policy that rejects any `navigate` URL the task has no need for.
2. Have the driver intercept requests and apply those same rules to each one.
3. Add egress policy to the container, so the network stops traffic hidden from the driver.
4. Keep uploads and downloads confined, or leave uploads off.
5. Put `confirm` in front of consequential members, the toolset's individual actions.
6. Give each session's browser host its own container or VM.

Budget real time for the first step. A production policy parses URLs the way the browser does instead of splitting strings, refuses unintended schemes, and assumes that hostnames and URLs found in page content may be attacker-chosen. It also depends on the driver for clicks, form submissions, redirects, and a page's own requests, and on egress rules for whatever URL checks can't observe.